A DevOps startup runs Claude Opus 5 for everything from summarizing build logs to autonomously repairing broken pipelines. Its configuration was inherited from an earlier model, and both spend and response time are higher than the team would like.

The effort parameter, `output_config.effort` in the Messages API, sets how many tokens Claude spends, and Claude Opus 5 supports all five levels. Inherited values should give way to a fresh effort sweep, meaning a run of the team's evals across the levels.

The baseline is `high`, which is the default. Demanding coding and agentic work such as pipeline repair can move to `xhigh`, and `max` is for a task that justifies unconstrained token spending. In the other direction, `low` and `medium` should be used liberally as the primary control over token cost and response time wherever evals show quality holding. Log summaries are worth testing there.